Read access and write access are the two levels of connector access in Claude Enterprise, and they carry different amounts of risk. Read access, the lower-risk level, lets Claude see the connected system: it can fetch a doc, search a tracker or read a dashboard. Write access lets Claude change the system by filing a ticket, editing a page or creating a new entry. With write access Claude acts as the member and can change or overwrite information in the application.